**The five Claude Code hook types**

A hook's `type` in Claude Code is one of `command`, `http`, `mcp_tool`, `prompt` or `agent`. Hooks are handlers that run automatically at set points in a session, called events. A `prompt` hook has an LLM evaluate whether an action should be allowed or blocked, while an `agent` hook spawns an agentic verifier that has tool access. Some events accept only a subset of the types. This handler is a prompt hook for the `Stop` event:

```json
{
  "type": "prompt",
  "prompt": "Evaluate if Claude should stop: $ARGUMENTS. Check if all tasks are complete."
}
```